The fix looked like a one-liner. A mining-equipment maintenance assistant calls the Claude API, and when a request is refused, its developer plans to swap the model name for another one and resend everything else untouched.

What she is building is a fallback: a second model, called a fallback model, takes over the refused request. Claude Platform treats this handoff as two questions, and her one-liner skips both. The first is which models can take over a refused request. The second is what to change in the request when one of those models does.

So the work has two steps. She picks her backup from the models that Anthropic's refusals and fallback reference names as able to take over, and she confirms her choice there rather than picking from memory. Then she applies the request changes given for that handoff, so that the request is adjusted for the model receiving it.